A game developer wrote a Claude Code hook that refuses `Read` calls on a huge generated asset index, since it clutters the conversation. A teammate typed `@` followed by the file's path in a prompt, and the contents went in anyway.

The hook uses PreToolUse, which runs only when Claude calls a tool. By default, a file referenced with `@` involves no tool call: Claude Code inserts its contents while building the prompt. No PreToolUse hook fires for it, not even one that matches `Read`.

To keep that path out of `@` references, the developer adds a `Read` deny rule for it. Alternatively, setting `CLAUDE_CODE_DISABLE_FILE_MENTIONS=1` in the shell, user settings, or managed settings turns the insertion off; it requires Claude Code v2.1.299 or later and is ignored in project and local settings.